# Change review: fixing a wildcard path on a Claude Tag authorization server

**Proposed plan from the admin**

> Our OAuth 2.0 authorization server is connected to Claude Tag, and someone entered `/*` as a path. I'll edit **Allowed API paths** in place. If that fails, I'll remove the server, which revokes its tokens, and reconnect it into our shared engineering bundle, because the original bundle isn't offered in the connect dialog.

**Reviewer's comments**

1. *Find the entry first.* A `*` in these lists matches only a literal `*`. Start with **Path prefixes** in the **Edit connection** dialog. If `/*` is there, delete it and save. If the entry is in **Allowed API paths**, you won't see it, because the console doesn't show that list.

2. *In-place editing isn't available for that field.* **Allowed API paths**, **Resource** and **Scope** change only by removing the server and connecting it again. The replacement connection comes with no **Methods** or **Path prefixes** limits, so note the current ones and add a step to restore them.

3. *Removal doesn't revoke tokens.* After **Remove** and **Remove server** in the **Authorization servers** table, the connection leaves its bundle and Claude stops using it within about a minute in both existing and new threads. Agent Proxy throws away its copy of the access token, yet the token stays valid with our server until it expires.

4. *Don't use the shared bundle.* An access bundle applies its whole contents to its places. The connection would reach everywhere the engineering bundle applies, and each place we added for this server would gain the rest of that bundle. Since the original bundle can't be chosen, create one for this server alone and apply it only where the connection applied before.